**What git can still see under the read block**

Priya, a backend developer, assumed that her company had locked Claude out of her home folder. She then noticed that commands in her Claude Desktop Code session could still open `~/.gitconfig`, where one remote URL contains a token.

Her administrator set `blockReadsOutsideWorkingDirectories`, a key that limits reads outside the working directories (the session's folder plus any allowed roots). It requires Claude Desktop 1.46388.1 or later and takes effect only in sessions running Claude Code v2.1.257 or later. Sandboxed shell commands under this key can still read:

* System locations such as `/usr`
* The session's plugin and attachment folders, which become read-only
* `~/.gitconfig` and the `config`, `ignore`, and `attributes` files under `~/.config/git`

Those git configuration files can themselves hold credentials, so the token in Priya's remote URL remains readable by sandboxed commands.